A travel planning app wants to show users what Claude is looking up, such as "ferry times to the islands", and then list the pages it found. The developer has been guessing the query from Claude's prose.

A streamed Messages API response with the web search tool carries this information as events, in this order:

1. A `content_block_start` event opens a `server_tool_use` block with `"name": "web_search"` and an `id`.
2. The query streams in `content_block_delta` events whose delta has the type `input_json_delta`, with the text in `partial_json`.
3. After a pause while the search runs, a `content_block_start` event delivers a `web_search_tool_result` block.
4. Claude's response with citations follows.

```sse
event: content_block_delta
data: {"type": "content_block_delta", "index": 1, "delta": {"type": "input_json_delta", "partial_json": "{\"query\":\"ferry times to the islands\"}"}}
```

To pair results with their query, match the result block's `tool_use_id` to the `id` of the `server_tool_use` block.